# Choosing Among Stop, StopFailure, Interrupt and SessionEnd in the TypeScript Agent SDK

Several hook events in the TypeScript Agent SDK have names about something ending. A hook is a callback run at a named event, and the data each callback receives differs. Pick the event whose input has the fields you need.

**You want the latest assistant text or a list of background work.** Use `Stop`. `StopHookInput` always includes the boolean `stop_hook_active`, and it may include `last_assistant_message`, `background_tasks` (an array of `BackgroundTaskSummary`) and `session_crons` (an array of `SessionCronSummary`).

**You want the same data for a subagent.** Use `SubagentStop`. `SubagentStopHookInput` repeats those four fields and adds `agent_id`, `agent_type` and `agent_transcript_path`.

**You want error information.** Use `StopFailure`. Its input has a required `error` typed as `SDKAssistantMessageError`. Two optional strings accompany it, `error_details` and `last_assistant_message`.

**You want to know where an interrupt came from and why.** Use `Interrupt`, which needs Agent SDK v0.3.335 or later. The callback gets three fields:

| Field | Values | Required |
|---|---|---|
| `source` | `"user"`, `"session"`, `"system"` | Yes |
| `reason` | `"stop"`, `"permission_denied"`, `"rewind"`, `"other"` | Yes |
| `via` | `"terminal"`, `"client"` | No |

**You want the session's exit reason.** Use `SessionEnd`. `SessionEndHookInput` carries `reason` as an `ExitReason`, which is one of the strings in the `EXIT_REASONS` array.

The name `reason` appears on both the `Interrupt` and `SessionEnd` inputs, but the types are declared separately. Check `hook_event_name` before comparing `reason` against a literal such as `"rewind"`.